At a mobile game studio, the platform lead keeps one admin credential in a shared vault so that any developer can adjust what Claude does in the studio's Slack channels. She thinks of it as a key for changing settings.

That key can do more if it holds the `write:claude_tag` scope. In the Claude Tag API (beta, Claude Enterprise organizations only), this scope alone lets an Enterprise Admin API key add a plugin to a Claude Tag Bundle, the object that gives Claude tools in the Slack channels and workspaces it's attached to. An added plugin's hooks and MCP servers run in the sessions that use the Bundle, so whoever holds the key can put code into Claude's sessions.

The studio should limit who holds a key with `write:claude_tag`. Developers who only check a Bundle's plugin list need `read:claude_tag`, which covers reading it.